`/create-viz` and `/build-dashboard` are the two slash commands in the Data plugin for Claude that produce visual output. `/create-viz` makes visualizations in Python. `/build-dashboard` builds interactive dashboards in HTML, and those dashboards include filters and charts. The plugin's marketplace listing describes its visualizations as publication-quality and its dashboards as interactive.